**Prompting a dynamic workflow**

A dynamic workflow prompt in Claude Code describes the harness you want. Claude turns it into a JavaScript script that orchestrates subagents, so much of the prompt covers the shape of the work rather than the task: the stages, one agent per item, what runs in parallel, where output is structured, and what to return. The Claude Cookbook's Python Agent SDK example begins like this and continues with VERIFY, SKEPTIC and REPORT stages:

```text
Use a workflow to fact-check the draft investor update at investor_update.md against
the source documents in sources/.
Structure the workflow exactly like this:
1. EXTRACT: one agent reads investor_update.md and extracts its ten numbered
highlights as structured output (claim number, claim text).
```